**New to the Claude API. How much can I send to Claude Opus 5, how much comes back, and can it look at screenshots?**

Claude Opus 5 (`claude-opus-5`) has a context window of 1M tokens, which is roughly 555k words on its tokenizer. On the synchronous Messages API, a response can run up to 128K output tokens. Screenshots are fine as input, because the model accepts both text and images. What it returns is text, so it can describe or analyze a picture but does not produce one. The 128K figure is specific to synchronous calls: the Message Batches API has a higher beta limit of 300k output tokens with the `output-300k-2026-03-24` beta header.